An administrator may want to shorten the setup or adjust a few extra settings while preparing an authorization server for the grants that a self-hosted Claude Managed Agents deployment signs. With Keycloak, the open-source identity and access management server, neither is allowed. It accepts these workload authorization grants without checking `resource`, `agent_id`, or `typ`, and the realm configuration has to make up the difference. No step gets skipped, and defaults outside the steps are kept.